**Q: What do I actually walk away with after doing the parameter exercise in Anthropic's bio-research plugin?**

You get a 2-page Parameter Strategy Document. That is the deliverable of the Parameter Fixation Strategy skill, Skill 4 of scientific-problem-selection in the bio-research plugin, which lives in Anthropic's knowledge-work-plugins GitHub repository. The skill helps a scientist decide which project choices, such as system, question, tool or application, to fix and which to leave open.

Page 1 is "Current State and Analysis." It includes a diagnostic summary of the fixed parameters and the Goldilocks test results, which record yes/no answers on over-constrained and under-constrained indicators, plus a verdict. Page 2 is "Strategy and Contingencies," covering the recommended parameter strategy and what to do if core assumptions fail.